A developer making a batch tool for wedding photographers plans an agent that opens a desktop image program, clicks through its export dialog and saves the results. She has already let Claude request shell commands and assumes that launching the program from the shell will be enough.

The Claude bash tool (`bash_20250124`) does not fit that plan, because its session works only at the command line and cannot run GUI applications, meaning programs with windows and buttons. The exchange consists of a command that Claude names in a `tool_use` block and the output that her application returns in a `tool_result` block.

The parts of her workflow that can be written as non-interactive commands do fit. Claude can request a script that processes the files, or an archive of the results with `tar -czf backup.tar.gz ./data`. The export step needs a command-line equivalent before this tool can drive it.